Jonas, a contractor juggling several client repositories, selected an old stopped job in his Claude Code overview. He had forgotten that the very same conversation was already running elsewhere. On his previous version the row simply failed, which made him think the work was damaged.

The overview was agent view, opened with `claude agents` and in research preview, where each background session (a conversation that runs without a terminal attached) has a row. Claude Code v2.1.203 handled this collision differently. Opening a stopped session whose conversation was already open in another running session began to be refused with a message instead of failing the row. When Jonas met that refusal on v2.1.203, it meant the conversation was live in another session, and that running session was the place to carry on the work.